Luis, a project coordinator, was told that Microsoft 365 would connect in Claude Desktop with his Windows work account and no questions. That held the first time. Last week he disconnected Microsoft 365 on his laptop, and on reconnecting he was asked to pick an account.

Nothing is broken. His company runs Claude Desktop on 3P (third-party deployment) with `microsoftAuthDefaultAccount` (since version 2.26454.0) set to `enabled`, which on Windows uses the work account already signed in. Users still get the account picker in some cases, such as a failed silent sign-in or a guest or personal account. They also get it once they have disconnected Microsoft 365 on the device, which is what happened to Luis, so he selects his work account from the list.

If the administrator later switches the key to `disabled`, the default, existing connections survive: turning it off signs nobody out.